Choosing a period in a TRES Finance ledger link works differently by case. An arbitrary range needs UTC dates in `YYYY-MM-DD` form together with the custom type:

```
?fromDate=2026-04-01&toDate=2026-04-30&dateType=Custom%20date
```

The last 30 days need no `dateType` at all, because `Last 30 days` is the default. For the whole history, `dateType=All%20time` is used alone, since `fromDate` and `toDate` would be ignored. The remaining `dateType` values are `Month to date`, `Year to date`, `Last month`, `Before this month`, `Year` and `Quarters`. These conventions come from tres-ledger-link, a skill in the TRES Finance plugin for Claude Code.